An annotation cannot keep naming a class that the library has dropped. Projects on the `anthropic` Python SDK 0.x that work with raw responses meet this case when they upgrade to 1.x. The raw-response calls themselves, recognizable by `with_raw_response`, have to be reviewed one by one. Imports and annotations that mention `_legacy_response` or the class name have to be changed. The removed class is `LegacyAPIResponse`.